**When a remote session transcript cannot be found**

A remote session that has not left the `pending` state, one that was deleted, and one belonging to an organization the requesting key has no right to read all produce the same status when you ask the Compliance API for their transcript through Retrieve remote session messages: 404. A badly formed `claude_remote_session_id` (the `cse_...` identifier in the path) is handled differently and produces a 400 response.